**The dollar value on my transaction doesn't equal the invoice amount. What does the TRES matching skill use to fix that?**

It uses the TRES `setManualFiatValue` mutation, which aligns the sub-transaction's fiat value with the invoice or bill's `origAmount`. The `tres-invoice-bill-matching` skill in the TRES Finance plugin flags this mutation's arguments as ones to verify at runtime, meaning it is among the operations most likely to need schema introspection with `introspect` or `build_query`. The shape the skill shows is:

```graphql
mutation AlignFiat($id: String!, $newFiatValue: String!, $currency: String) {
  setManualFiatValue(id: $id, newFiatValue: $newFiatValue, currency: $currency) { success }
}
```

The skill tells Claude never to run it without a clear yes. If you decline, the match still proceeds, but the invoice or bill may stay partially paid.